Both Helm installs finished without errors, yet the lead of a parking-app team wants proof that the agent's commands really run in a pod on the cluster.

Self-hosted Claude Managed Agents on Kubernetes offers a simple check. With the `ant` CLI pointed at your server, create an agent and start a session in the environment `default`, which the charts create. The quickstart names `compose-sandbox` at that step, so replace it. Ask the agent to run `hostname`, and it replies with the name of the sandbox pod that ran the command. Then list the pods:

```bash
kubectl -n cma get pods
```

A pod of that name appears beside the dispatcher's. By default it goes away about 5 minutes after the agent's turn ends, so a missing pod calls for asking the agent to run `hostname` again. Ctrl+C leaves the chat.